Claude for Outlook reads the gateway's model list each time the Claude pane loads, when it connects through an LLM gateway that uses `gateway_api_format: anthropic`. A change to that list, which comes from `GET /v1/models`, therefore needs no log-out. The user closes the Claude pane, selects an email, and selects the Claude button again. If the gateway now lists the model and the model menu still doesn't appear, the user restarts Outlook, or reloads the page in Outlook on the web.